**Can I put a client's name in a project tag value, or will other people see it?**

*We're on Claude Enterprise and want to label claude.ai projects for chargeback. I assumed only admins could see the tags.*

That assumption is wrong. Everyone in your Claude Enterprise organization can see project tag key names and their values, so keep sensitive information out of both. A project tag is a label on a claude.ai project with two parts: a tag key, which is the category you report on (such as `cost_code`), and a value, which is the code itself (such as `CC-4410`). Before you name a key or add a value through the Admin API for project tags (in beta), check that you're comfortable with every member reading it.